**Blocking remote sessions where the sandbox does not work**

In Claude Desktop on third-party (3P), version 1.40609.0 or later, a Code session can run its Claude Code engine on another machine over SSH, so commands execute on that host and not on the user's device. An administrator who does not want sessions on a host that lacks a working sandbox can have them refused. To see where a given host stands, the administrator checks the sandbox status on the remote host.